Describe a task, watch Claude plan it and carry it out, and adjust the direction as it goes: this pattern changes an ordinary chat with Claude into a working session. Planning and execution belong to Claude, while the description and the steering belong to the person. The product that works in this way is called Claude Cowork.